**Is the Claude API rate limit the same for everybody?**

*I just started building on the Claude API and assumed there was one fixed cap that all customers share. What's the number?*

There isn't one number. The rate limit that applies to your Claude API requests depends on the usage tier your organization is in. Usage tiers are levels that each come with their own spend limits and rate limits, so an organization in one tier works under different limits than an organization in another. The limits themselves are currently measured in requests per minute, input tokens per minute, and output tokens per minute. To find the figures that apply to you, open the Claude Console, which shows your organization's current tier and its limits.